Tool response annotations are a possible extension to the Model Context Protocol (MCP) that the Tool Annotations Interest Group has on its discussion agenda. Its charter poses, as an open question, whether annotations on tool responses should be added to the protocol. The charter takes no position either way. Exploring the idea is in scope for the group, while a binding change to the specification has to go through the SEP process.